Google Cloud Storage can hold your bucket if you use Claude Models on Google Cloud (Anthropic managed), where it is the supported provider, or Claude Platform, where Amazon S3 is the alternative. A team on Claude Platform on AWS uses Amazon S3. So before creating a bucket, identify the platform that your Claude requests go through. These pairings apply to customer-owned storage, the bucket you supply for Anthropic's beta Enterprise Frontier Safeguards (EFS).